**Q: I'm fairly new to Claude Code and I answer a lot of permission prompts. Is there a way to see whether auto mode would actually cut them down for me?**

Run the `/insights` command. Claude Code 2.1.281 added an auto mode recommendation to `/insights`. Auto mode is the mode in which a permission classifier can handle permission decisions, and the recommendation estimates how many permission prompts it could have handled in your recent sessions. The figure is drawn from your own recent work, and it is an estimate rather than an exact count.